The team behind a spreadsheet-cleanup product wants its Claude assistant to work in a cloud setup that their Go provisioning program defines and names, with an identifier they can save.

Claude Managed Agents calls this an environment. In the Anthropic Go SDK it is created through the beta namespace with `client.Beta.Environments.New`. The parameters take a `Name` and a `Config` union, whose `OfCloud` variant selects a cloud configuration:

```go
environment, err := client.Beta.Environments.New(ctx, anthropic.BetaEnvironmentNewParams{
    Name: "my-dev-env",
    Config: anthropic.BetaEnvironmentNewParamsConfigUnion{
        OfCloud: &anthropic.BetaCloudConfigParams{
            Networking: anthropic.BetaCloudConfigParamsNetworkingUnion{
                OfLimited: &anthropic.BetaLimitedNetworkParams{
                    AllowPackageManagers: anthropic.Bool(true),
                    AllowMCPServers:      anthropic.Bool(true),
                },
            },
        },
    },
})
if err != nil {
    panic(err)
}
fmt.Println(environment.ID) // env_...
```

The call returns two values, the environment and an error. After checking the error, the program reads `environment.ID`, which begins with `env_`. Teams that need no programmatic provisioning are advised to keep environments in version-controlled files synced with the `ant apply` CLI command.